**Permission reference: roles and the move from standalone Claude Design to Claude**

Permissions matter at three points when an organization moves its Claude Design work into Claude, where projects become artifacts.

| Stage | What's needed | If it's missing |
|---|---|---|
| Opening the standalone version | An Owner turns it on in Organization settings > Claude Design; with custom roles, each person's role includes Claude Design [standalone] | No one can move or download projects while it's off |
| Moving work (Enterprise plans with custom roles) | The project owner's role has Artifacts, plus Design systems if they own a design system, plus Design under the HIPAA-ready configuration | That person's projects and design systems stay in the standalone version until the role is fixed |
| Working after the move | The person's role keeps Artifacts | Editing, changing sharing, and using Claude on the projects are blocked until the role has it again |

The first problem can appear after an upgrade from a Team plan to an Enterprise plan, when people find they can't open the standalone version even though it doesn't close until December 14, 2026.

The second is recoverable. After fixing roles or files, click "Move what's left" in the banner or in the Claude Design menu on the Artifacts page. Work that has already moved is skipped. If someone recreated a project by hand in Claude, the original still moves as its own artifact and the recreated version isn't changed.

The third deletes nothing. A person whose role loses Artifacts can still open their projects from a link, export them, and delete them.